**Archive or individual parts for `files[]`: how should I choose?**

Decide by whether your HTTP client lets you set each part's file name. `POST /v1/organizations/plugins`, the create call of the Claude Enterprise Plugins API, accepts either one `.zip` or `.plugin` archive, or one multipart part per file. With separate parts, each part's file name is read as the file's path within the plugin, for example `.claude-plugin/plugin.json` or `skills/account-research/SKILL.md`. If the manifest arrives under its base name alone, as `plugin.json`, it is not found. Send separate parts only when you control those full paths, and upload a single archive whenever a path cannot be set. Both forms require the `write:plugins` scope.